A small nonprofit's director, Ophelia, has a chat app, a mailbox, a shared drive, a wiki, a task tracker and a customer relationship database. She has one afternoon for setup and must decide which to hook up first.

The README of Anthropic's Enterprise Search plugin recommends an order. Start by connecting chat, email and cloud storage, which it writes with the placeholders `~~chat`, `~~email` and `~~cloud storage`. After that, add a wiki, a project management tool and a CRM as needed. Each is connected via MCP, and further sources are added in the user's MCP settings.

Following this advice, Ophelia spends her afternoon on messages, mail and files such as docs, sheets, slides and PDFs. She can bring in the other three when her questions call for them, since results grow more complete as more sources are connected.